How do you know the link between a workspace and your own AWS KMS key went through? The developer of a knitting-pattern assistant on the Claude API clicked **Confirm** a moment ago and has two windows open, the Claude Console and her AWS logs.

Each window gives its own signal for customer-managed encryption keys (CMEK) on Claude Platform. In the Console, the message **Workspace settings updated.** confirms that the key was attached to the workspace. On the AWS side, your cloud provider's audit log shows Anthropic's calls to the key once the key takes effect, so those entries are tied to the key taking effect and not to the click itself.

From this point the attachment is permanent. The key can't be removed from the workspace or replaced, and deleting it leaves Anthropic unable to recover the data it protects.